**A customer flipped to Unlinked and swears they touched nothing. We did restore our secret store from last night's backup. Related?**

Very possibly. With Claude Platform OAuth Linked billing, which is in beta, every refresh replaces the refresh token you sent, so a backup can hold tokens that were replaced hours ago. If a replaced refresh token reaches `auth.claude.com` more than 30 seconds after its replacement, the request gets `invalid_grant` and the connection ends. Every token for that connection is revoked, including the newest ones, and the customer shows as **Unlinked**. Nothing can bill that customer until they link again, so they have to go through linking once more. Don't send restored refresh tokens that may already have been used.